The skill named letmewatch ships as part of LetMeWatch, a plugin in the Claude marketplace. It analyzes video files by extracting key frames with scene detection. The skill's description also says when it applies: "Use when the user wants you to watch, review, or analyze a video file (screen recordings, bug reports, tutorials, demos)." Those four kinds of video are the examples the description gives.